**Can `--repository-folder` on the self-hosted runner point at a folder inside the base folder?**

In most cases yes, but only at `--capacity 1`. The `--repository-folder` flag names the folder that Claude Code self-hosted runner sessions use for a repository. Claude Code 2.1.329 (November 19, 2026) changed it to take most folders in the base folder when the runner is at `--capacity 1`.

Two limits came with that change. With a capacity above 1, naming a folder in the base folder stops start-up. And when a session for another repository overlaps such a folder, that session is refused. If your runner won't start after you raise its capacity, check this flag.